Amazon Bedrock and Microsoft Foundry (hosted on Azure) each list four models for compaction and preserved thinking, the Messages API beta under which thinking blocks can stay valid in turns kept after the API summarizes older messages. Three models overlap: Claude Opus 5.5, Claude Sonnet 5.5, and Claude Haiku 5.5. The lists diverge on the fourth slot, which holds Claude Fable 5.1 on Amazon Bedrock and Claude Sonnet 5.6 on Azure-hosted Microsoft Foundry.